**What ongoing obligations should I tell a bring-your-own-bucket customer about?** I'm drafting an onboarding checklist for Enterprise Frontier Safeguards and want to cover what happens after setup day.

List three things that the customer should plan to keep when they supply their own Enterprise Frontier Safeguards (EFS) bucket:

1. The bucket itself, in Amazon S3 or Google Cloud Storage.
2. Any key of their own. The key is optional, so this item applies only if they bring one.
3. Anthropic's access to both the bucket and the key.

Explain the constraint on your side as well: once the workspace that you linked to the customer uses the bucket, you can't delete its storage destination. A failure of their key or bucket usually affects only their own traffic.